When someone changes their budget in a used-car shopping assistant, the app goes back and overwrites the earlier message that held the old figure. Since that shortcut went live, fresh chats keep breaking with a Claude API 400 error: an invalid `signature` in a `thinking` block that "is bound to a different conversation."

Thinking blocks are Claude's reasoning, which the app returns with the history. A returned block goes through a prefix check, and the things to examine after a failure are `system`, `tools`, and the messages before the block. To stop new conversations from failing, keep the history append-only: add to the end and leave earlier entries as they were sent. Here, the revised budget becomes a new `user` message.

This change protects new conversations. One that still has the edit in its history fails again when resent and needs separate recovery.